Aiko has spent a month writing small pieces of code at Claude's request. Now she has a busy fortnight ahead and is unsure whether to pause the teaching behavior, get rid of it, or adjust it to suit her.

The README of Anthropic's learning-output-style plugin gives three ways to manage changes:

- **Disable** the plugin, which keeps the code installed on the device.
- **Uninstall** the plugin, which removes the code from the device.
- **Update** the plugin, which here means creating a local copy of it to personalize it.

For a pause, disabling leaves the code in place. For a permanent exit, uninstalling clears it away. If Aiko wants her own version, the README hints that she can ask Claude to read https://docs.claude.com/en/docs/claude-code/plugins.md and set it up for her.